Amazon Bedrock's `user_profile_id` body field does the job that the `anthropic-user-profile-id` header does on the Claude API: it names the end customer a Claude request is for. The field goes at the top level of the request body, next to the other request fields, and holds the customer's `uprof_` user profile ID:

```json
{
  "user_profile_id": "uprof_..."
}
```

Support is partial. Only some Bedrock models and endpoints take the field, and a request that includes it anywhere else can return a 400.